A wedding planner on a Pro plan rarely has a free hand to open apps during an event day. She wants the panel that Claude made for her iPad's main screen to draw on outside information, and she worries it will only work while Claude is open.

Home Screen widgets made in the Claude app are not limited that way. According to the Claude changelog of December 14, 2026, a widget can use a connector or websites and can ask Claude, even when the app is closed. One condition comes first: she has to allow access. Once she does, the widget can reach those sources without the app being open. She should also know that when the widget asks Claude, it counts toward her usage limits, then uses credits if they're on. The feature is in beta on Pro, Max, and Ultra plans.